Tools with enum fields are the Claude Haiku 5.5 substitute for a prefill used in classification. A prefill is a final assistant turn in the Messages API `messages` list that the model continues, and Claude Haiku 5.5 rejects it with a 400 error. For controlling output format more generally, structured outputs do the job. A prefill with a different aim, getting past an introductory preamble, turns into a system prompt instruction that asks for a direct answer.